Claude Opus 5.6 is the migration target for Claude Opus 4.7. The two share a 1M-token context window and a 128K-token maximum output on the synchronous Messages API, and they differ in four respects:

- Price per million tokens (input / output): $4 / $20 versus $5 / $25
- Thinking: adaptive and always on, versus adaptive
- Default effort on the Claude API: `medium` versus `high`
- Reliable knowledge cutoff: October 2026 versus January 2026

In each pair the first value belongs to Claude Opus 5.6.